A 99.1% API mapping completion rate, meaning 2,888 APIs converted out of 2,913, was the backend result of rebuilding a Korean construction company's 20-year-old project management system. Simultaneously, on parallel tracks running 24/7, 1,340 screens belonging to a main portal and a partner portal were taken off the proprietary MiPlatform frontend and rebuilt in React. LG CNS carried out both conversions with Claude Code.